Claude Pro and Max subscribers gained a way to connect Slack to Claude, as Anthropic announced on January 26, 2026. "Max" in that update covers more than today's Max plan: an editor's note on the "Claude and Slack" post says references to Max written before October 30, 2026 take in the plans now called Max and Ultra. What these subscribers received was the Slack connector, first released on October 1, 2025.